Two kinds of key can encrypt Sealed Safety Data, the stored prompts, responses, and model reasoning from Claude's most capable models: the customer's own or an Anthropic-managed one. On the beta Enterprise Frontier Safeguards (EFS), the recommendation is the customer's. The default Anthropic managed option allows both as well, and it adds a second question of who reviews flagged Safety Cases, the customer's team or a small, specialized team at Anthropic. On Anthropic managed, the reviewer and the key both fall under Enterprise Data Controls.